**Q: We're looking at message threads on the Claude API for a support chat where users wander off and come back after lunch. Will the thread still be there?**

A: Don't count on it. Message threads are a beta feature in which the API keeps the conversation, so each later request sends only the new messages instead of the whole history. They are best-effort and short-lived. Plan for a thread to expire 5 minutes after the last response that the API stored. There is also a hard upper bound: the API deletes every thread no more than 1 hour after its last use. A thread therefore suits quick back-and-forth exchanges and isn't storage. For users who return later, keep your own copy of the conversation so that you can resend it and start a new thread.